Until a customer's Amazon S3 or Google Cloud Storage bucket passes **Test setup** for the Enterprise Frontier Safeguards beta, the Claude Console labels it **Needs setup**. A bucket that has passed but has no workspace using it is labeled **Ready**. When a workspace is set to use this customer-owned storage, the label is **Active**. If the most recent check on the bucket didn't pass, the status to expect is **Failed last check**.